# Questions and Answers on the claude-for-legal "M&A Diligence — Standard" Columns

"M&A Diligence — Standard" is the default buy-side contract review schema in the tabular-review skill of the corporate-legal plugin, in Anthropic's claude-for-legal repository.

**How many columns does it have?**
It has 21: `counterparty`, `agreement_type`, `effective_date`, `term`, `auto_renewal`, `termination_for_convenience`, `termination_notice`, `change_of_control`, `assignment`, `exclusivity`, `liability_cap`, `indemnification`, `governing_law`, `dispute_resolution`, `most_favored_nation`, `minimum_commitments`, `ip_ownership`, `confidentiality_term`, `insurance_requirements`, `audit_rights` and `notices`.

**How are renewal and no-cause termination recorded?**
The `auto_renewal` column takes `none`, `annual`, `fixed_period` or `evergreen`. Who may terminate without cause appears in `termination_for_convenience` as `none`, `either_party`, `target_only` or `counterparty_only`.

**Where do competition limits and pricing protections go?**
Restrictions on competing or contracting with others belong in `exclusivity` ("Exclusivity / Non-Compete"): `none`, `exclusive_supplier`, `exclusive_customer`, `non_compete`, `non_solicit`, `territory_restriction` or `most_favored_nation`. Pricing clauses have a separate column, `most_favored_nation` ("MFN / Pricing Protection"), with `none`, `mfn_pricing`, `price_matching` and `benchmarking_right`.

**What are the options for disputes, insurance and audits?**
Disputes are sorted in `dispute_resolution` into `litigation`, `arbitration_binding`, `arbitration_nonbinding`, `mediation_first` or `silent`. The `insurance_requirements` list is `none`, `general_liability`, `professional_liability`, `cyber`, `workers_comp` and `umbrella`. For `audit_rights`, the values are `none`, `counterparty_may_audit_target`, `target_may_audit_counterparty` and `mutual`.

**What extra columns suit government, property or financial deals?**
The skill's column reference suggests novation consent requirements, flow-down clauses, security clearance and FAR/DFARS citations for government contractors. Its real estate list covers renewal options, rent escalation, CAM provisions, subordination and estoppel requirements. Regulated financial targets get regulatory approval conditions, capital requirements and FINRA/SEC filing triggers.